**Q: I keep stepping effort upward on the same Claude model hoping it clears my quality bar. How do I know when to quit that model?**

Watch realized thinking tokens, the thinking tokens actually produced per eval case. Compare them before and after a step to higher effort. If the count doesn't change, the effort dial is dead for that model family. Every higher setting in that row of your model × effort grid is then the same configuration at a higher price, so mark the row exhausted and stop spending runs on it. Do this check before crediting any upward step with an improvement, because a small score gain from one eval run can be sampling noise.